Size, growth, fundamental profitability and operating efficiency are covered by seven starting columns in a peer comparison. After the Company name, Revenue serves as the size metric on an LTM (last twelve months), quarterly or annual basis as context requires, and Revenue Growth shows year-over-year change. Gross Profit (revenue less cost of goods sold) feeds Gross Margin, its ratio to revenue. EBITDA, or earnings before interest, tax, depreciation and amortization, feeds EBITDA Margin in the same way. These are the core Operating Statistics & Financial Metrics columns of the comps-analysis skill in anthropics/financial-services.